**Design question: build our own summarizer for long chats, or use the platform's? We want Claude to retain its reasoning in the latest exchanges.**

Given that goal, let the API write the summary through Claude API compaction (beta, header `compact-2026-09-04`). Models with preserved thinking, such as Claude Fable 5.1, run a prefix check that ties each thinking block to the conversation that produced it. The check accepts a swap to an API-written summary, so later thinking can stay valid, provided compaction runs on a model with preserved thinking, kept turns directly follow the summarized messages unchanged, and `system` and `tools` don't change.

A summary from your own code replaces the messages that the thinking came after, so the thinking fails the check. That holds wherever the prefix check runs, whether or not on-demand compaction is involved.